**Four reference topics behind an MCP tunnel in Claude Enterprise**

An MCP tunnel in Claude Enterprise depends on software that you deploy, called the tunnel stack. The stack includes a tunnel client, which connects to the tunnel and receives its requests, and a proxy, which connects to your MCP servers. It also has a setup component that can create certificates. You deploy it on Kubernetes with Helm or on a Linux host with Docker Compose.

*Configuration* means two things for this stack: proxy settings and chart values. Anthropic's Configuration page for Claude Enterprise tunnels covers both.

*Network requirements* are a separate topic with three parts: hostnames, ports, and forward proxy settings. Network access has a second side that is set out among the limits for MCP servers. The stack's proxy reaches those servers over IPv4 only, and by default it allows only the RFC 1918 private ranges.

*Releases* are recorded by version and by digest on the Releases page. Upgrading from one release to another is handled under Migration, which also covers leaving research preview.

*Setup repairs* include two actions: running setup again and revoking a certificate authority (CA) that is unused. The CA signs the server certificate that identifies your proxy to Anthropic. A tunnel holds at most 2 CAs, and an expired CA still counts until someone revokes it, so an unused one occupies half of the allowance.